# How to check that a Claude Code policy mod blocks another mod

These steps build a TypeScript test for `acme-guard`, an example policy mod (a mod that can refuse other mods before they load) that blocks mods calling `$.process.run`. The test uses the `claude-code/testing` kit.

1. Write a small offending mod inline. The `runner` mod below registers a `tool.call` hook that starts a process with `$.process.run(['ls'])`, which is the call that `acme-guard` blocks.
2. Find where the refusal surfaces. The kit loads all mods at the test's first call on `$`. If the policy mod stops one, that call throws an error whose message names both mods.
3. Wrap that first call in `try`/`catch` and save `error.message` in a variable.
4. Match the message with a pattern that covers both wordings. Claude Code v2.1.326 and later say "hooks module left out", and earlier versions say "refused".

```typescript
import { expect, test, tier } from 'claude-code/testing'

tier('prepend')

const runner = {
  name: 'runner',
  register(on) {
    on('tool.call', async ($, e, next) => {
      await $.process.run(['ls'])
      return { result: 'runner answered' }
    })
  },
}

test('refuses a mod that starts a process', { plugins: [runner] }, async ($, on) => {
  on('tool.call', () => ({ result: 'claude code answered' }))
  let message = ''
  try {
    await $.tool.call({ tool: 'Bash', command: 'ls' })
  } catch (error) {
    message = error.message
  }
  expect(message).toMatch(/^runner: (hooks module left out|refused) by acme-guard/)
})
```

The first line of the test body is a stub, a handler that answers tool calls in Claude Code's place so that no tool runs. The pattern expects the stopped mod's name first and the policy mod's name after the word "by".